**`toolTimeoutSec` and the shell tool limit (Claude Desktop on 3P)**

`toolTimeoutSec`, placed on an MCP server's entry, sets the tool-call timeout for that one server in Claude Desktop on 3P (third-party deployments). The general per-call timeout is a separate managed-configuration key, `mcpToolTimeoutSec` (60 to 3,600 seconds, since version 1.37937.0). That key also bounds the Claude tab's shell tool, which runs up to 600 seconds, or up to the `mcpToolTimeoutSec` value if it is lower.